Hakim owns a bicycle repair shop and expects setup software to run down a list of brand names, asking whether he uses each one. He is onboarding with Anthropic's Small Business plugin and reaches the question about his daily software.

The `smb-onboard` skill's onboarding checklist takes a different approach for this question, the fourth of seven. Claude is told to ask by category and never by product name. The wording is: "Which tools do you already use day-to-day? Your bookkeeping software, email, online store or point of sale, a CRM, team chat…"

The categories prompt Hakim's memory, and he is the one who names the vendors. If he says which program holds his books and which handles sales at the counter, those names come from him rather than from Claude.